Why would an unchanged classification prompt register about 30 percent more tokens after a model upgrade on the Claude API? If the move was from Claude Haiku 4.5 to Claude Haiku 5.5, the explanation is the newer tokenizer that Claude Haiku 5.5 shares with Claude 4.7 and later models. All models on that tokenizer produce approximately this many extra tokens for identical text. How far a particular prompt grows depends on what it contains, so the precise figure can differ from one prompt to another.